**Can Compliance Settings be disabled by provisioning?**

An administrator who has enabled the Compliance API for an organization through the Claude API endpoint Update Compliance Settings (`POST /v1/organizations/compliance_settings`) may wonder whether a provisioning process could later switch those settings off. It will not: disabling Compliance Settings, the resource whose `state` shows if the Compliance API is on, is something that automated provisioning never does.